An approval queue at a municipal parking app vendor holds network changes overnight. A change is prepared on Tuesday and sent on Wednesday, and sometimes Claude Platform answers with status 409. The job's generic retry sends the identical body again.

The 409 comes from the version check in the IP allowlist Admin API (beta). Each `POST /v1/organizations/ip_allowlist` carries the `ip_ranges_version` from an earlier read. If that version no longer matches the stored list and the request would change the list, the response is 409 and nothing is saved. An identical retry still holds the old version, so the job should read again, apply its change to the fresh list, and send the result. In Python:

```python
fresh = client.beta.organization.ip_allowlist.retrieve()

client.beta.organization.ip_allowlist.update(
    ip_ranges=[*fresh.ip_ranges, "2001:db8::/48"],
    ip_ranges_version=fresh.ip_ranges_version,
)
```

Here `client` is `anthropic.Anthropic()`.